**Should our shared client config set `self-hosted-2026-12-01` globally now that we're rolling out grants? Some of us use curl, some use `ant`.**

There's no need for that when you give an agent access through a workload authorization grant (beta) on self-hosted Claude Managed Agents. Among those steps, only the request that creates the `wag` vault credential needs the `self-hosted-2026-12-01` beta.

Your `ant` CLI users have one thing to watch on that request. The `--beta` flag replaces the default beta rather than adding to it, so they must name both values:

```bash
--beta managed-agents-2026-04-01,self-hosted-2026-12-01
```

The curl users send the same pair in the `anthropic-beta` header of that request.